**Decision guide: buying a partner tool through Claude Marketplace**

Through Claude Marketplace, part of a company's Anthropic commitment can go toward partner tools its teams already use, such as Snowflake and Vercel, so no new budget request is needed. The conditions and examples here are as Anthropic reported them on September 23, 2026.

**Does the company hold an Anthropic commitment?** The option applies to companies that do. Anthropic presents the marketplace as a way for sellers like Snowflake and Vercel to reach customers already building on Claude and to give those with a commitment a faster way to buy.

**Is the company eligible?** The option was in limited preview. Eligibility had to be checked by talking to the account team or submitting a request.

**Which reported purchase is closest to the need?**

- *Expanding an existing contract.* Power Digital, five years a Snowflake customer, enlarged its Snowflake commitment in 2026 from approved budget, which let its teams scale usage quickly. John Saunders, its Senior Vice President, Innovation, said the company manages hundreds of tools and that the contract was being drawn up by the time it asked.
- *Buying an API to build on.* ThoughtSpot applied its purchase of Snowflake's inference API to its existing Anthropic commitment, and its product team could begin building on budget already set aside.
- *Changing plan type.* CodeRabbit went from pay-as-you-go to a committed Vercel plan, funded from its recently expanded Anthropic commitment. With the budget approved, the deal closed within a week. Blair Pierson, Head of Global Partnerships, named flexibility as the value and said CodeRabbit can deliver the same value to its customers on the marketplace.